**`BetaContentBlockSourceContent`**

`BetaContentBlockSourceContent` is a union type in the Claude API beta Messages reference, meaning that a value of this type takes one of a fixed set of forms. It has exactly two alternatives: a `BetaTextBlockParam` object or a `BetaImageBlockParam` object. Its definition lists no other block type.

```
BetaContentBlockSourceContent = BetaTextBlockParam or BetaImageBlockParam
```